Filtering on mitochondrial quality control, filtering cells and genes, saving counts in a layer, selecting highly variable genes and subsetting to them can all be done for scvi-tools in one call. Gene selection takes batches into account when `batch_key` is given, and `setup_anndata` for the chosen model is run afterwards. The function is `prepare_adata()`, which the scvi-tools skill in Anthropic's Bio-Research plugin provides in `scripts/model_utils.py`.

```python
from model_utils import prepare_adata

adata = prepare_adata(adata, batch_key="batch", n_top_genes=2000, min_genes=200, max_mito_pct=20)
```